**Q: Beyond escaping characters, what are the JavaScript and link rules for untrusted data in a Claude for Legal dashboard?**

The dashboard template (`references/dashboard-template.md`) in Anthropic's claude-for-legal repository sets three rules for values that came from outside the session. First, the inline JS sorter/filter must set cell text via `textContent`, never `innerHTML`. Second, the dashboard must not emit `<script>` blocks whose contents interpolate untrusted strings. Third, untrusted URLs must not be rendered into `href` or `src` without a scheme check, and the only schemes allowed are `http:`, `https:` and `mailto:`. These rules sit alongside the requirement to HTML-escape outside values, and they apply to every dashboard, every time.